Whenever a helper agent finishes, Priya's build dashboard should show how much work is still running and how many scheduled jobs exist. Her first draft labels those numbers as belonging to the helper that just stopped.

The numbers are available, but the label is wrong. In the Python Agent SDK (`claude-agent-sdk`), a hook callback for the `SubagentStop` event receives a `SubagentStopHookInput` with two optional lists. `background_tasks` (`list[BackgroundTaskSummary]`) covers in-flight background work, and `session_crons` (`list[SessionCronSummary]`) covers session-scoped scheduled tasks. Both describe the parent session, not the subagent. Priya should show them under the parent session's heading, and because either key may be absent, she supplies an empty list as the default.

```python
from typing import Any
from claude_agent_sdk import HookContext


async def parent_status(
    input_data: dict[str, Any], tool_use_id: str | None, context: HookContext
) -> dict[str, Any]:
    tasks = input_data.get("background_tasks", [])
    crons = input_data.get("session_crons", [])
    print(f"Parent session: {len(tasks)} background tasks, {len(crons)} scheduled")
    return {}
```